# Three tool capabilities in `anthropic_models`, compared

Each model listed by the `anthropic_models` data source of the Anthropic Terraform provider has a `capabilities` object, a map from capability names to support details. The object always contains a key for every known capability: `async_tools`, `batch`, `citations`, `code_execution`, `context_management`, `effort`, `image_input`, `pdf_input`, `server_tools`, `structured_outputs` and `thinking`. Three of these keys concern tools and answer different questions.

| Key | Question it answers | Condition to remember |
|---|---|---|
| `server_tools` | Does the model support the web search and code execution server tools? | `supported` is true when at least one of the tools is supported. |
| `code_execution` | Can code that the model runs in the code execution tool call the request's other tools? | Support for the tool itself is in `server_tools.code_execution`. |
| `async_tools` | Does the model accept async tools? | When `supported` is false, a request using them gets a 400. |

The first two are easy to confuse. The top-level `code_execution` key covers cases such as programmatic tool calling and dynamic filtering for web search and web fetch, where running code reaches out to other tools in the request. Whether the model has the code execution tool at all is reported under `server_tools`.

A true `supported` value in `server_tools` also does not guarantee that a request succeeds. An organization can still have a supported tool rejected, for example when an admin has turned web search off.

Async tools means three things here: the `wait_20261101` tool, a `tool_result` whose `status` is `running`, and later results for the same tool call. Using any one of them with a model that lacks support produces the 400.